**Q: I was thinking of turning off the sandbox in the pull request review crew. It has nothing to do with how many approvals a PR needs, does it?**

It does, and the CI README for Anthropic's pr-review-crew quickstart says to keep the sandbox on. The check `review-crew / people` asks for no approval on a low risk change with no finding a test proved, and one for medium risk or any proven finding. The count for low and medium changes comes from the crew's report, and that report is written by the job that ran the pull request's code in the sandbox. The job that executes the code under review is therefore the same job whose output supplies those counts.